A workforce analyst opens her dashboard a few weeks into an AI assistant trial and finds that agents are spending longer on each contact, not less. Her first instinct is to report the trial as a failure.

A customer pilot of Amazon Q in Connect, the Claude-powered customer service assistant of Amazon Connect, shows another possible reading. Jack Hutton, a product manager for the product, described it in Anthropic's case study: "For one customer pilot, their average handle time actually increased. But this is because agents who normally would just transfer away hard contacts could now solve them." Average handle time is the average time an agent spends on a contact. In that one pilot it rose because difficult contacts stayed with the first agent and were solved. The analyst could check her own transfer numbers before drawing a conclusion.